Getting more value from a single connection between Claude and an external tool is possible by building multiple skills, each a set of procedural instructions, on top of one Model Context Protocol (MCP) server. Spec-to-implementation, knowledge capture, research and meeting prep can each be handled by a skill of their own. Those four are the separate skills offered by Notion, which Anthropic's December 2025 article on skills and MCP servers names as the demonstration of this pattern.